**Pre-Release Checklist for Agent Skills That Bundle Scripts**

Before you share an Agent Skill (a `SKILL.md` file plus any scripts and resources) whose code has dependencies or goes online, work through this list. The environment a Skill receives is set by the product surface that runs it, so each item names the surface it concerns.

**All surfaces**

- [ ] You have written down where the Skill will be used: claude.ai, the Claude API or Claude Code. Network access differs across all three, and package rules differ between the Claude API and Claude Code, so design for the constraints of each target.

**claude.ai**

- [ ] The Skill does not assume connectivity. User or admin settings decide whether it gets full network access, partial access or none, so two people running the same Skill might see different results from an online step.

**Claude API**

- [ ] Every imported library is already present. Only pre-installed, pre-configured packages exist there.
- [ ] You compared your imports with the package list in the code execution tool documentation.
- [ ] No script tries to install a package while it runs, because runtime installation is not possible.

**Claude Code**

- [ ] You reviewed each network call on its merits. A Skill here can reach whatever any other program on the user's computer can reach.
- [ ] Any package the Skill installs is installed locally. Global installation is discouraged because it can interfere with the user's machine.

A Skill intended for both Claude Code and the Claude API needs extra care with the dependency items: a local install step is acceptable in Claude Code but unavailable on the API.